A wrong note in an agent's memory can set off what Curative CEO Fred Turner calls "doom loops," in which a bad memory can never be cleared. The health insurer has experience with both designs. Its sales agent Brad retains memories, and Curative's assessment is that this works but has to be handled with care. For provider contracting the company chose isolation instead, so a single run handles only one provider and carries nothing over between deals. That memoryless design belongs to Gwen, Curative's contracting agent on Claude.